Priya took over an approval bot from a colleague whose script never stored the identifier returned when a Slack channel was set up for Claude. She needs it to edit the channel's instructions.

The Claude Tag API, which manages Claude's settings in Slack channels and is in beta for Claude Enterprise organizations, can look the identifier up from Slack's own workspace and channel IDs. Both appear in the channel's address when Slack is open in a browser.

```bash
curl \
  "https://api.anthropic.com/v1/organizations/claude_tag/slack_channels?slack_workspace_id=T01ABCD2EFG&slack_channel_id=C05HJKL6MNP" \
  -H "x-api-key: $ANTHROPIC_API_KEY" \
  -H "anthropic-version: 2026-10-21" \
  -H "anthropic-beta: experimental-claude-tag-2026-10-21"
```

The channel comes back in `data`, and its `id` starts with `slch_`. An empty `data` tells Priya that the channel isn't set up in Claude Tag. The key needs the `read:claude_tag` scope.